**The ambiguity clause in Anthropic's scope prompt for Claude Fable 5.1**

The ambiguity clause is one sentence of the prompt Anthropic suggests for keeping Claude Fable 5.1's coding changes within the task. It applies when a request can be understood in more than one way:

```text
Where the task is ambiguous, implement the reading its wording and the surrounding code most directly support, state that assumption in your summary, and don't build for the other readings as well.
```

Two things decide the interpretation: how the task is worded and what the nearby code suggests. The summary then records the choice for the developer.